# The `ant` CLI project: platforms, layout and license

`ant` is the official command-line interface for the Claude Platform, developed in the `anthropics/anthropic-cli` repository. It brings the Claude API into the terminal, where you can send messages, manage agents and sessions, upload files and script against every API endpoint.

## Supported systems

The CLI requires macOS, Linux or Windows.

## Reaching Amazon Bedrock

Amazon Bedrock is one of the places the CLI can send requests. Naming a region turns it on, either through the `--bedrock-region` flag or through the `ANTHROPIC_BEDROCK_REGION` environment variable. Requests then go to Bedrock in that region, signed with your AWS credentials:

```sh
export ANTHROPIC_BEDROCK_REGION=us-east-1
ant beta:bedrock:agents list
```

## The `sandboxes/` directory

The repository holds more than the CLI. Its `sandboxes/` directory contains the pieces for running Claude Managed Agents self-hosted sandboxes. That directory is a separate Go module, and it has its own README.

## Licensing

The project is licensed under the Apache License, Version 2.0. It previously used the MIT License, and two categories of material remain under MIT:

1. versions released before the change of license, and
2. third-party contributions merged before the change.

To tell which license covers a given version, establish whether it was released before or after the change. For a third-party contribution, the deciding point is whether it was merged before the change.